Claude should be able to view and file tickets on a shipyard's work-order service but not delete them, says the brief handed to an integration developer. With the Claude Tag API, a beta available to Claude Enterprise organizations only, the way to pass selected HTTP methods is an allow entry: a domain entry in a Bundle that names the host and lists the permitted methods.

```json
{
  "match": {
    "hosts": ["orders.example.com"],
    "methods": ["GET", "HEAD", "POST"]
  },
  "action": {"type": "allow"}
}
```

He sends this body to `POST /domains` under the Bundle's URL. The entry alone doesn't guarantee that `DELETE` is stopped. A method left off the list still goes through when a Bundle credential or a different allow entry matches the request, such as one for `*.example.com` with `methods` set to `null`. He reviews the credentials and other allow entries for overlap.